"I set the option, so the library must switch the preview on for me." That assumption shaped a short function in a Rust service that drafts safety briefings for demolition crews. The function sets a backup for declined requests and nothing else.

The Claude API Rust SDK (the `anthropic` crate, in beta) does not work out beta headers from the fields on a request. Calling `.fallbacks(...)`, the setter for server-side refusal fallbacks, fills in the field and leaves the header off. Every beta feature needs a separate `add_beta()` call on the params, with that feature's beta name:

```rust
use anthropic::types::beta::messages::{BetaFallbacksParam, BetaMessageParam, MessageCreateParams};

let params = MessageCreateParams::new(
    "claude-opus-5-6",
    [BetaMessageParam::user("Draft the morning briefing for site 4.")],
    16000,
)
.add_beta("server-side-fallback-2026-07-01") // the header
.fallbacks(BetaFallbacksParam::Default); // the field
```

The params then go to `client.beta().messages().create(params)`.